To route sandbox traffic through the `cma-egress` proxy on a Docker Compose install of self-hosted Claude Managed Agents, tell the stack which hosts are allowed and which extra Compose file to load. Both go in the `.env` file beside `docker-compose.yml`. The comma-separated host list belongs in `CMA_EGRESS__ALLOWED_HOSTNAMES`, and `docker-compose.egress.yml` is named in `COMPOSE_FILE`:

```
CMA_EGRESS__ALLOWED_HOSTNAMES=api.github.com
COMPOSE_FILE=docker-compose.yml:docker-compose.egress.yml
```

Start the stack afterward with `docker compose up --build -d`.